### What the 0.64 to 0.98 result actually shows

*A teammate quotes a Claude migration where a score jumped from 0.64 to 0.98 and says our quick checklist pass over the prompt will do the same. Fair?*

The numbers are real, but they come from a different kind of cleanup. In that one measured migration, a mid-tier model at low effort scored 0.64 under the dated prompt and 0.98 after cleanup. The cleanup was the round-3, transcript-driven kind, with edits based on run transcripts and made on an already frozen model. Your checklist pass resembles the lighter mechanical audit done before models and effort levels are compared. Whether that audit alone rescues such a setting is untested, so measure it on your own eval.